**The `note` field in MCP app payloads**

The `note` field is a short per-item value that Anthropic's build-mcp-app skill suggests adding to an MCP app's payload. It holds the reason Claude picked that item, and the widget renders it as a callout on the item's card, so users see the reasoning inline with the choice. The skill attaches one condition: the field should be mentioned in the tool description, so that Claude populates it. The advice appears under the heading "Put Claude's reasoning in the payload" in the mcp-server-dev plugin.